Picture a data-cleanup job in which Claude reads a file, runs a command, checks the output and repeats, for perhaps forty minutes. The job runs a long time, uses several tool calls and proceeds asynchronously. Of the two ways Anthropic offers to build with Claude, the one best suited to work that spans minutes or hours in this way is Claude Managed Agents (beta), a pre-built harness on managed infrastructure.